`BetaSelfHostedWorkStopRequestParam` is the Go SDK type that carries the force option when you stop a work item in self-hosted Claude Managed Agents (beta):

```go
BetaSelfHostedWorkStopRequest: anthropic.BetaSelfHostedWorkStopRequestParam{Force: anthropic.Bool(true)}
```

Setting it marks the work item `stopped` immediately instead of waiting for the worker to confirm, though an in-flight tool call ends no sooner. The equivalent is shorter elsewhere: `Force = true` in C#, `.force(true)` in Java and Rust, `force=True` in Python, and `--force` in the `ant` CLI.